The `thread` parameter turns on message threads, a beta feature of the Claude Messages API that stores a conversation on the server briefly. Add it together with the beta header `message-threads-2026-08-12`. What comes back is an ordinary message. The beta runs on the Claude API, Claude Platform on AWS, Claude Models on Google Cloud (Anthropic managed) and Microsoft Foundry. A Python SDK example:

```python
client = anthropic.Anthropic()

first = client.beta.messages.create(
    model="claude-opus-5-6",
    max_tokens=1024,
    messages=[{"role": "user", "content": "Hi! I have a question about an order."}],
    thread={"type": "create"},
    betas=["message-threads-2026-08-12"],
)
```